Tomasz manages the user directory for a manufacturing company and already sets some Claude Office add-in options on individual accounts. He asks whether the rules that allow or deny add-in features can be stored on those accounts too.

They can't go there. The rules make up `access_policies`, a JSON list of allow and deny statements, and that value belongs in the add-in manifest or in the bootstrap configuration. Anthropic's Entra app carries eight keys as extension attributes, and `access_policies` is not one of them. Size is a second obstacle: an attribute is capped at 256 characters, and more than one statement soon outgrows that.

With the `claude-for-msft-365-install` plugin, Tomasz can pass the array to `/claude-for-msft-365-install:manifest` as the `access_policies` key. If he uses per-user bootstrap, covered by `/claude-for-msft-365-install:bootstrap`, the same array can go there instead.